**Opening a URL, going back or forward, and reloading**

Four browser movements share a single tool in the Claude Messages API: visiting a URL, stepping back, stepping forward and reloading. One string, `url`, selects among them. An address in that field is visited, with https:// assumed when no protocol is written. The values "back", "forward" and "reload" trigger history navigation instead. A reload looks like this:

```json
{"url": "reload"}
```

That object has the type `BrowserNavigateInput`, and the tool in the browser toolset that receives it is `navigate`.